Zoom Phone has separate rate limits, according to the Zoom plugin's `build-zoom-rest-api-app` skill in the `anthropics/knowledge-work-plugins` repository. For anyone integrating the Zoom Phone API, the skill lists two documents in order. The first is `references/phone.md`, which holds the Phone API endpoints. The second is `concepts/rate-limiting-strategy.md`, which it cites for the separate Phone rate limits.